Producing the same project status report again and again involves repeating the same process each time. Those steps can be captured once, so that mentioning the workflow by name or by description anywhere in Claude causes Claude to run it automatically. The way to set this up is to create a custom Skill that embeds every step of generating the report.